Two runs of the same tests on an unchanged Claude-powered wine-pairing app give noticeably different pass percentages. The developer uses 25 dishes, each run twice, and wants to know how much wobble to expect.

The `/claude-api build-eval` workflow estimates this as the noise floor of an eval's pass-rate, the size of swing that chance alone produces. It is about `1/sqrt(n·reps)`, where `n` is the number of cases and `reps` is the repetitions per case. In plain Python:

```python
from math import sqrt

n, reps = 25, 2
print(1 / sqrt(n * reps))  # about 0.14
```

For 25 cases and 2 reps, the noise is about ±14 points. The formula depends on the product of the two numbers, so the developer can shrink the wobble by adding dishes, adding repetitions, or both.